`mcp-proxy`, the proxy in a Claude Enterprise MCP tunnel stack, performs no authentication of whoever calls it. A process that can reach the proxy can therefore reach the MCP servers behind it. The Helm chart includes a NetworkPolicy that blocks all ingress to the stack's pods, but the block takes effect only when the cluster's network plugin enforces NetworkPolicy. Confirm that your plugin does.